# Questions and answers: Voyage AI model packages on AWS

These answers come from the Claude Cookbooks embeddings guide, which explains how to reach Voyage AI's text embedding models through AWS Marketplace.

**What has to be agreed to before subscribing?**
After a user picks a model on the model package listing page and clicks *Continue to subscribe*, a page titled *Subscribe to this software* appears. The guide asks for a careful review of its details. "Accept Offer" is the button to click if both the user and their organization agree with three things: the standard End-User License Agreement (EULA), the pricing and the support terms.

**What is the Product Arn?**
It is the model package ARN, and Boto3 requires it to create a deployable model. It is presented once the user selects *Continue to configuration* and chooses a region.

**Which ARN should be copied?**
The one that corresponds to the selected region.

**Where does deployment happen?**
The recommended place is SageMaker Studio. The user creates a JupyterLab space there, uploads `deploy_voyage_code_2_sagemaker.ipynb` from the `voyage-ai/voyageai-aws` repository on GitHub, and carries on in that notebook.

**Which models does Voyage recommend in general?**
The guide lists two. `voyage-2` has a context length of 4000 and produces embeddings of dimension 1024, and `voyage-code-2` has a context length of 16000 and produces embeddings of dimension 1536.